Session `metadata` tells the Slack × Claude Managed Agents bridge where to reply, but it does not prove that the session is the bridge's own. Anyone with credentials for the same Anthropic workspace can start a session on the same agent with `slack_channel` and `slack_thread_ts` values of their choosing. A handler that trusted those keys would post that person's text into the Slack channel with the bot token. According to Anthropic's quickstart, checking `session.agent.id` and `session.environment_id` is a useful first filter and nothing more, because agent IDs are not secrets.